Model Context Protocol (MCP) integration was an important reason Zapier chose Claude, and Anthropic's case study calls it invaluable for Zapier's complex technical environment. "Claude's ability to work with MCP servers is incredibly powerful," said Reid Robinson, Zapier's Lead Product Manager of AI, noting that it enables connections across the company's internal tools and data sources. As one example, Zapier team members use the Zapier MCP in Claude to search Slack by keyword.